**Request checks in Claude Code's self-hosted Agent Proxy**

A check is a description of a request that the self-hosted Agent Proxy, a proxy running in your own network, sends to Anthropic. When a Claude Code session makes an HTTP or HTTPS request through the proxy, the check goes out first, and nothing is forwarded until it has been sent. The proxy decrypts HTTPS connections whichever port they use. Connections to the Anthropic API are an exception and can be handled differently.